Reporting a score gap between two models both with and without certain attempts protects against blaming a model for a bug in the eval harness. The attempts in question share a failure mode seen from only one of the models, such as tool calls written in a convention the harness refuses to accept. Counting them as capability misses would distort the comparison. Finding them requires sorting each model's failures by cause first, the per-model classification that `/claude-api hillclimb` performs before its final report quotes a gap.